**Advisor tool quick start in Python**

The advisor tool (beta) is called in the Claude Python SDK through `client.beta.messages.create` with the beta header `advisor-tool-2026-03-01`. The top-level `model` names the executor, which performs the task. The `model` inside the tool definition names the advisor, which supplies strategic guidance. Here `claude-sonnet-5` executes and `claude-opus-5-6` advises:

```python
import anthropic

client = anthropic.Anthropic()

response = client.beta.messages.create(
    model="claude-sonnet-5",
    max_tokens=16000,
    betas=["advisor-tool-2026-03-01"],
    tools=[
        {
            "type": "advisor_20260301",
            "name": "advisor",
            "model": "claude-opus-5-6",
        }
    ],
    messages=[
        {
            "role": "user",
            "content": "Build a concurrent worker pool in Go with graceful shutdown. Keep it brief.",
        }
    ],
)

print(response)
```